**My test-runner tool takes several minutes. How do I tell Claude "still working on it" so the conversation doesn't freeze?**

Use async tools on Claude Platform's Messages API (`/v1/messages`) with a model that supports them. Your application does two things. It declares the wait tool in the request's `tools` array; Claude calls that tool when it has nothing else to do or say until a result arrives, and your application answers it. Then, when Claude calls the slow tool, your application replies immediately with a `tool_result` block carrying this field:

```json
"status": "running"
```

That block is called a running result, and it leaves the call open. Claude can call other tools or reply to the user in the meantime. Once the tests finish, send the outcome in another `tool_result` block for the same call.